Lena's Model Context Protocol (MCP) server passes a context-inclusion setting in its sampling requests. A reviewer flagged the setting as outgoing, and she is hunting for a similarly named replacement value.

The migration path names no such value. Her `sampling/createMessage` requests carry:

```json
"includeContext": "allServers"
```

SEP-2596, MCP's feature lifecycle policy (created 2026-04-17), classified the `includeContext` values `"thisServer"` and `"allServers"` as Deprecated. The migration path is to omit the field or to send:

```json
"includeContext": "none"
```

The two values have no independent removal clock. `includeContext` is a parameter of `sampling/createMessage`, and SEP-2577 deprecates the Sampling feature as a whole. The values follow Sampling's deprecation schedule and are removed no later than Sampling itself, so Lena should track that schedule, knowing that changing this one field leaves her on a feature that is itself being retired.